**I set up an environment under my own account. Can I point a Claude Tag channel at it?**

No. Environments that you set for Claude Tag channels must be scoped to the organization, not to an individual account, so one scoped to your own account doesn't qualify. Use an organization-scoped environment for the channel.

In Claude Tag, an environment is the sandboxed compute configuration that a session runs in, where a session is the unit of work behind one conversation. The environment includes a network access setting. That setting is one of the things that can allow an outbound request, and a request with no rule, no domain entry, and no environment network access setting allowing it is blocked.